The Intuit Credit Karma plugin has a single entry under the "Tools" heading of its Claude marketplace listing:

```
get_credit_factors
```

No other tool appears there. The same listing describes the plugin as giving a breakdown of the key factors affecting a user's credit score, along with a rating on each factor.